The Google Drive integration connects Claude to a researcher's existing collection of papers. With it connected, Claude can search that collection, identify papers the researcher has already read, and organize new findings alongside the current library. No manual uploading is required. In Claude Academy's literature review workflow, Google Drive is a suggested way to expand research infrastructure, while the PubMed connection is the required one for searching the PubMed database.